A museum's audio-guide team is shifting its script-writing tool from a direct Claude API account to access through Google Cloud. The migration checklist has one line, "copy API key," and assumes the uploaded exhibit notes will be waiting on the other side.

Claude Models on Google Cloud (Anthropic managed) uses a new Anthropic organization, so the checklist needs more lines:

- **Access:** API keys don't come along. Grant IAM roles (Google Cloud's access roles) on the project in place of creating keys.
- **Workspaces:** These don't transfer either and have to be recreated.
- **Claude Console settings:** Configure them again in the new organization.
- **Stored resources:** Files, skills, batches, and Claude Managed Agents resources remain in the old organization.

The exhibit notes, stored as files, are in that last group, so the team needs a plan for them before switching the tool over.